Lorikeet, which offers a plugin in the Claude marketplace, names several kinds of businesses among its customers. Its listing states: "Our customers include global FinTech, HealthTechs, crypto marketplaces, and other complex businesses." This is Lorikeet's own description of its customer base. The platform gives such businesses AI agents that work across voice, chat and email.